**We've been logging how people use our product for a while now. Is there a structured way to have Claude turn that into product improvements?**

Anthropic's guide "The Founder's Playbook: Building an AI-Native Startup" includes an exercise for this in its Scale stage chapter. Start by giving Claude a summary of your product's interaction data, covering three things: what you've been collecting, how long you've been collecting it, and what you know about how users engage with the product over time.

Then make two requests. Ask Claude to identify the three highest-signal behavioral patterns in that data, and ask it to design a feedback loop that turns each pattern into a systematic model improvement. Behavioral signals, in the guide's usage, are things like which outputs users accept and which they reject.